**Worked example: reconciling streamed previews in Claude Managed Agents**

The Chat SDK × Managed Agents quickstart (`managed-agents/chat-sdk` in anthropics/claude-quickstarts) streams replies token by token into a browser chat. Its whole token-streaming feature is one query param, always on, set when `src/managed-agents.ts` opens the session's event stream:

```ts
event_deltas: ["agent.message"]
```

With it, one agent message produces three kinds of event. Suppose the final text is `On it, searching now.`

1. `event_start` announces the id that the buffered `agent.message` will carry. The server opens a streamed `thread.post(asyncIterable)`, and the bubble appears at once.
2. `event_delta` fragments arrive while the model writes, for instance `On it,` and then ` searching`. Each is pushed straight through, so the text sent so far is `On it, searching`.
3. The buffered `agent.message` arrives with the complete text and closes the post.

The quickstart treats the buffered event as the truth. Previews are best-effort, are never persisted, and are always a verbatim prefix of the final text. Reconciliation is therefore one expression, followed by ending the stream:

```ts
final.slice(sent.length)
```

Here it yields ` now.`, the part that no fragment delivered.

**If the model request errors.** The buffered event for that preview never comes, and `span.model_request_end` closes the preview instead.

**If previews are unavailable.** An organization without session streaming, or an `@anthropic-ai/sdk` version without `event_deltas`, produces only buffered events. The same loop then posts `On it, searching now.` whole. The quickstart's rule is that no previews must mean no change: the behavior from before streaming survives as a degraded path through the same loop, with no second code path.